Employee feedback surveys, developer pulse surveys and leadership trust surveys are examples of the polling that remote and hybrid teams can automate inside Slack and Microsoft Teams, according to one Claude marketplace listing. The same listing adds standups, daily updates, status reports and team check-ins to what can be automated, and says any kind of poll or survey is covered. The assistant it describes is Geekbot.